Adopting SPIFFE or its reference implementation SPIRE is not a precondition for federated authentication to the Claude API. A company might have its workload identities in Okta as service applications, or it might run a self-managed Kubernetes cluster whose projected service account tokens identify its workloads. Either source is accepted, alongside SPIFFE-conformant issuers that emit OIDC-compatible JWT-SVIDs (signed JSON Web Tokens holding a SPIFFE ID). All three paths belong to one Claude Platform feature, Workload Identity Federation (WIF).